**`DesignProjectArtifactPublished` (Claude Compliance API)**

`DesignProjectArtifactPublished` is one of the activity objects that `GET /v1/compliance/activities` can return, with the type value `design_project_artifact_published`. It records that a Claude Design project's content was published as a claude.ai artifact. Publishing in this way makes a snapshot of one of the project's files viewable outside the project's sharing settings. The field `design_project_id` names the project whose content was published, with an ID such as "design_proj_01HX...".